Adding a hook to your user, project, or local Claude Code settings never displaces a hook the organization has defined in managed settings, because entries from the different settings levels are merged. The managed hooks stay in place and yours are added alongside them. An administrator who wants to stop user, project, and local hooks from running can do so from managed settings by turning on `allowManagedHooksOnly`.